An undo button is the next item on Tomasz's list for his configuration-editing agent. He wants to restore whatever a file held before the agent replaced it, and one large data export came back with nothing to restore.

In the TypeScript Agent SDK, the `Write` tool's result, `FileWriteOutput`, has two fields that matter here: `originalFile`, the previous content, and `structuredPatch`, the array of diff hunks. For a newly created file, `originalFile` is null and `structuredPatch` is empty. On an overwrite, `originalFile` carries the previous content.

One exception explains the export. When the previous content is larger than about 10 MB, Claude Code skips the diff and returns `originalFile` null and `structuredPatch` empty, even though a file was overwritten. Tomasz can restore from `originalFile` when it is a string, but for files above that size the result gives his undo button no earlier text.